Samir, an engineering manager, exports his company's Claude spending to a spreadsheet and finds the model and product columns blank. He suspects missing data.

The export uses the legacy `GET /v1/organizations/analytics/cost_report` (Claude Enterprise plan, `read:analytics` key). Every result row includes eleven dimension fields: `claude_tag_category`, `claude_tag_user_id`, `context_window`, `cost_type`, `inference_geo`, `model`, `product`, `rbac_group_id`, `slack_channel_id`, `speed` and `token_type`. Each is null unless that dimension is in `group_by[]`, the parameter that splits a time bucket into rows:

```bash
curl -G https://api.anthropic.com/v1/organizations/analytics/cost_report \
    -H "Authorization: Bearer $ANTHROPIC_API_KEY" \
    -d 'starting_at=2026-09-01T00:00:00Z' \
    -d 'group_by[]=model' \
    -d 'group_by[]=product'
```

Some grouped rows still hold null. `model` can be null for code execution or some flat fees, `product` for unattributable usage, and `token_type` is filled only when `cost_type=tokens`. Each bucket reports at most its top 100 groups. New integrations should use `GET /v1/organizations/analytics/cost`.